**A managed MCP server has disappeared from Claude Desktop**

If a managed MCP server is missing from Claude Desktop and `main.log` shows `managedMcpServers entry "<name>" dropped`, read the reason logged with it. One cause is an incomplete entry with **Omit resource parameter** set to **On**. Check three things. A **Client ID** must be present. **Scope** can't consist only of `openid`, `profile`, `email`, `address`, `phone` and `offline_access`. The sign-in location must be given as a **Tenant ID**, exactly one **Authorization server** entry, or the **Authorization URL** and **Token URL** pair while **Authorization server** is empty.